**Pros and cons of giving a Claude API agent bash, in two lines?**

Pro: breadth. Through a bash tool, Claude has broad programmatic leverage and can perform almost any action, without you defining a tool for each one.

Con: your harness, the application code that handles Claude's tool calls, gets no hook tied to a specific action. It receives a command string of the same shape every time, so it has nothing typed to intercept, gate, render, or audit.

A dedicated tool supplies what bash lacks for one action: a hook with typed arguments. The usual way to get both is to begin with bash and promote individual actions to dedicated tools as the harness needs control over them.